Confining an IAM role to one customer's workspace on Claude Platform on AWS, while letting it use an API key, takes the two statements below. Opening the Claude Console stays unavailable: `AssumeConsole` has no workspace ARN binding, so the wildcard misses it, and a role limited to one workspace should go without it. This pattern is called per-customer workspace isolation.

```json
"Statement": [
  {
    "Effect": "Allow",
    "Action": "aws-external-anthropic:*",
    "Resource": "arn:aws:aws-external-anthropic:us-west-2:123456789012:workspace/wrkspc_01AbCdEf23GhIj"
  },
  {
    "Effect": "Allow",
    "Action": "aws-external-anthropic:CallWithBearerToken",
    "Resource": "*"
  }
]
```